Each Monday, a book publisher's digest compares plugin names with last week's list. This week it announced one plugin removed and one added, although an editor had only retitled her own tool. In the Claude Enterprise Plugins API, `name` is not a safe key for that comparison. For an organization-owned plugin it is fixed, but it changes when a member renames their own plugin in claude.ai. It is also unique only within one marketplace, so two marketplaces in the same organization can each hold a plugin with the same name. The digest should compare `id` values and show `name` as a label. This Python SDK call needs an Enterprise Admin API key with the `read:plugins` scope:

```python
client = anthropic.Anthropic()

current = {}
for plugin in client.organization.plugins.list(limit=20):
    current[plugin.id] = plugin.name
```